`files/_data.jsonl` holds the Artifact's content in a Compliance API ZIP archive of a Claude Data dashboard (`claude_dashboards`) or a Claude Motion film (`claude_motion`). For a dashboard, that means its page, queries, rows that editors saved and saved query results. For a film, it means its code, text, editors' changes and a list of media files. The file has only the current content, which can change without a new version. It omits earlier versions, a dashboard's drafts and a film's other variants, and it can hold material that a film doesn't show.